**Finding out which plugins and skills your organization uses**

An Owner of a Claude Team or Enterprise organization who wants to know which plugins and skills people actually use doesn't have to open each item's page in turn. A single list covers all of them and offers two ways to answer the question: a **Users (30d)** column and a **Most users** sort. That list is in **Organization settings**, as the **Inventory** tab of **Plugins & skills** or as the **Plugins** page, depending on the layout. The role labeled **Admin** in the members list doesn't include these settings.